Client mode of the `status` skill, part of the legal-clinic plugin in Anthropic's anthropics/claude-for-legal repository, drafts a case update addressed to the clinic's client. The skill describes that reader as probably stressed and possibly unfamiliar with legal process. It sets the reading level according to the plain-language standards in the plugin's configuration file, `~/.claude/plugins/config/claude-for-legal/legal-clinic/CLAUDE.md`, and the default level is 6th grade.